**Finding the document, page and passage behind a statement**

To learn which document backed a given statement from Claude, which pages the evidence was on, and which exact wording shaped the answer, an application built on Claude with Amazon Bedrock reads a dedicated part of the response. That evidence is recorded statement by statement once the PDF's document dictionary includes `"citations": {"enabled": True}`. The parts holding the document, page numbers and influencing text are the citations content parts.